Imagine connecting a bucket for Enterprise Frontier Safeguards on Claude Platform on AWS (beta), then deciding before any workspace uses it that the connection should go. Will removing the storage destination destroy the bucket? No, your S3 bucket survives. Removal is only possible at this stage, because a destination whose bucket a workspace uses can't be deleted. The `aws-external-anthropic` IAM action that authorizes it is `DeregisterAccountExternalStorage`.